One answer in Wen's Claude Code session read differently from the rest, and she suspected another model had written it. She had started the session with `--fallback-model` configured, so she ran `/model` to confirm. It showed her usual model, which left her puzzled.

Both observations can be true. The `--fallback-model` option names a model that takes over after an availability error, and the takeover lasts for that one turn only. It does not register as a change in `/model`. Claude Code records it as a notice in the transcript instead.

To find out whether the fallback handled the odd answer, Wen should scroll back to that turn and look for the notice. Running `/model` is still the right check for other kinds of switches, such as an unavailable default model on Amazon Bedrock, but it won't reveal this one.